Two colleagues at an architecture studio both complain that Claude "stopped" on them, but their problems differ. Aiko worked in many chats all morning and has to wait before sending more messages. Ben has one sprawling conversation about a building specification that can't take any more content. Aiko hit a usage limit, which controls how much a person can use Claude across all conversations; it concerns quantity over time. Ben hit a length limit, which controls how long any single conversation can become and reflects the depth and complexity of that one chat. The remedies differ accordingly. Aiko can wait for the reset, upgrade her plan, or continue on usage credits if they are enabled. Ben can start a new conversation or use a project to handle larger amounts of information more efficiently.